A principal investigator asks her student for one figure showing whether batch correction changed anything, and how the two models they tried compare.

The scvi-tools reference `scrna_integration.md` in Anthropic's bio-research plugin offers a visual assessment with three side-by-side panels, each colored by batch:

```python
import matplotlib.pyplot as plt

fig, axes = plt.subplots(1, 3, figsize=(15, 4))

sc.pp.pca(adata)
sc.pl.pca(adata, color="batch", ax=axes[0], title="Before (PCA)", show=False)

sc.pp.neighbors(adata, use_rep="X_scVI")
sc.tl.umap(adata)
sc.pl.umap(adata, color="batch", ax=axes[1], title="After scVI", show=False)

sc.pp.neighbors(adata, use_rep="X_scANVI")
sc.tl.umap(adata)
sc.pl.umap(adata, color="batch", ax=axes[2], title="After scANVI", show=False)

plt.tight_layout()
```

The left panel is PCA before integration. The middle is a UMAP built from neighbors on `X_scVI`, the latent representation from the unsupervised scVI model. The right is a UMAP from neighbors on `X_scANVI`, produced by the label-using scANVI model. Neighbors and UMAP are recomputed for each representation.